**I've used `ssh -i` with this server for years, yet Claude Desktop says "SSH key not accepted". Is the network blocking me?**

That message isn't about reaching the machine. In Claude Desktop, `SSH key not accepted` and `Check your username and SSH key for <host>` mean that the remote machine refused your login.

Make the connection's settings match what you type in a terminal. Set **SSH host** to the `user@hostname`, or the `~/.ssh/config` name, that you type after `ssh`. Set **SSH key (optional)** to any key file that you pass with `-i`. For the command below, the host is `devbox` and the key is `~/.ssh/id_ed25519`:

```bash
ssh -v -i ~/.ssh/id_ed25519 -p 2222 devbox
```